Cancelling work that is no longer wanted, such as a reply for a page that the user has closed, can be done two ways in the Anthropic TypeScript SDK. For a request, hand an `AbortSignal` to the `signal` request option and trigger it. For a stream that came from `client.messages.stream()`, call the stream's method directly:

```typescript
stream.abort();
```

Neither case involves a failed connection or an error response from the Claude API. Both end with the SDK throwing `APIUserAbortError`, which a general check for `APIError` will also catch.